**Q: My computer use code passes `computer_20251124`. After switching to Claude Opus 5.6 on Claude Models on Google Cloud (Anthropic managed), it gets rejected. Is computer use missing there?**

Computer use is supported on that platform; the tool version is the problem. On Claude Models on Google Cloud (Anthropic managed), four models reject `computer_20251124`: Claude Opus 5.6, Claude Sonnet 5.6, Claude Fable 5.2 and Claude Mythos 5.2. Switch to `computer_toolset_20260801`.

Apart from those known rejections, which computer use tool versions the platform accepts is unconfirmed. If you pair another model with a given tool version, see whether the computer use documentation names this platform, and test the combination before shipping it when the page doesn't settle the question.